**`getAllSubscriptions` (Zoom Commerce API)**

`getAllSubscriptions` is the operation ID of `GET /commerce/subscriptions` in the Zoom Commerce API. It gets the paid subscriptions for a Zoom partner. The API's base URL is `https://api.zoom.us/v2`, so the full request line reads:

```http
GET https://api.zoom.us/v2/commerce/subscriptions
```

The endpoint is listed under the Subscription tag in `commerce.md`, a reference file in the rest-api skill of the partner-built Zoom plugin in anthropics/knowledge-work-plugins. Scopes are defined per operation, and the exact ones should be checked on the Zoom API Hub operation page before implementation.